Owen, who builds features for a running club's app, asks a model to grade the daily eating plans that Claude writes through Vertex AI. His only instruction to the grader is to judge whether each plan is good. He distrusts the scores, and they don't tell him what to fix.

The missing piece is a set of evaluation criteria: specific requirements that the prompt's output should meet. Claude Academy's course Claude with Google Cloud's Vertex AI gives two reasons to define them. They help the evaluation model grade outputs consistently, and they give clear targets for improvement. For an athlete meal-planning prompt, the course says good output should include:

- a daily caloric total
- a macronutrient breakdown
- meals with exact foods, portions and timing

Owen uses these three items as his grading criteria.